A night-shift supervisor's crew works straight through midnight, and she wants to know whether units finished at 2 a.m. count toward yesterday or today.

The Operations Command Center dashboard, made by the morning-plant-pulse skill in Anthropic's Claude for Manufacturing plugin, always prints the production day and the day-boundary convention, because a third shift crossing midnight changes which day a number belongs to. The header looks like this:

```
<Site>: Operations Command Center
Fairview Plant · Updated Sep 1, 2026 04:12 · data as of Sep 1, 2026 03:52
Production day: Aug 31, 2026 · day starts 07:00
```

It gives the site, an "Updated" time, a "data as of" time, the production day and the hour the day starts. "Updated" is the publish time of the run. On a fallback page, which is offered in the conversation, that line says "Generated" in its place.